**An update floor that developers can't override**

To give everyone in an organization the same lowest installable Claude Code version, with no way for user or project settings to change it, an administrator puts `minimumVersion` in managed settings. Individuals and teams can also use the key on their own, since user, project and local settings files all accept it. The value is written as a string, for example `"2.1.323"`. No value is set by default, and text that doesn't form a valid version has no effect because Claude Code ignores it.